**Newbie question: when server-side fallback kicks in, does my message thread just switch over to the other model and carry on?**

It doesn't. A message thread, the Claude API beta that stores a conversation under each response `id`, is tied to a single model. A turn written by a fallback model is therefore never stored.

You still receive the response normally and can use it. The limit is on the next step: its `id` won't work as `previous_message_id` in a continue request, and trying it returns a 404 error with the code `thread_not_found`. Keep your own copy of the conversation so that you can send all of it, with the fallback model's reply and your next message, in a new create request.